**`build-mcp-app` on widget scope**

The `build-mcp-app` skill, one of the skills in the `mcp-server-dev` plugin in anthropics/claude-plugins-official, advises keeping MCP widgets "small and single-purpose". A widget here is an interactive component that an MCP server serves and the host renders in an iframe in the chat. The skill illustrates the rule briefly: "A picker picks. A chart displays." It warns against building a whole sub-app inside the iframe and recommends splitting such a design into multiple tools with focused widgets.